A maintenance planner wants a copy of a breakdown write-up to file with the asset's paperwork and asks whether Claude can just save it and skip the long chat message. Under the `breakdown-to-next-report` skill of the Claude for Manufacturing plugin, the answer is that she can have the file, but not in place of the reply. The skill tells Claude to print every document it produces in the reply, in full. Saving a copy as well is fine, as Word or Excel per `../../shared/replies.md`, and never as `.txt`. The reasoning is that the person reads the reply, and every delimited block and outbound check lives in it. In the skill's words, "a document only on disk has been neither seen nor checked." She therefore gets the full text in the conversation, with a Word or Excel copy as an optional extra.